`name` and `toolset_name` do separate jobs in a `tool_use` block from Claude's browser use tool. `name` holds the member tool, the individual browser action such as `navigate` or `read_page`. `toolset_name` is `"browser"` and identifies the toolset. A Messages API response containing such blocks has a `stop_reason` of `"tool_use"`.

```json
{
  "type": "tool_use",
  "id": "toolu_01NRLabsLyVHZPKxbKvkfSMn",
  "name": "navigate",
  "toolset_name": "browser",
  "input": { "url": "https://example.com/docs" }
}
```